Jamal was given edit rights to his nonprofit's published component library on claude.ai, yet his update from Claude Code refuses to publish. The only recent change is that the owner created a public link so a volunteer could take a look.

That link is the blocker. Claude Code's `/design-sync` command publishes a React design system to a Design System artifact, and syncing to an existing artifact has two conditions. The person syncing must own the artifact or be an editor, and the artifact must have no public link. Jamal meets the first condition but not the second.

The artifact's owner can fix either problem, by making someone an editor or by removing the public link. After the owner removes it, Jamal starts a new session and runs `/design-sync` again.